An intern joining a podcast-transcription startup wants to run the team's TypeScript summarizer on her own machine. She searches the code for the place to paste a secret and finds that the `AnthropicVertex` client takes its Google login from somewhere else.

The summarizer calls Claude Models on Google Cloud (Google managed), where the SDK client authenticates with Application Default Credentials. Local development requires the gcloud CLI, Google Cloud's command-line tool, so installing it is her first step. Setting up Application Default Credentials might then require one command:

```bash
gcloud auth application-default login
```

The credentials have to belong to an identity whose IAM role includes the `aiplatform.endpoints.predict` permission, such as Agent Platform User (`roles/aiplatform.user`). With the CLI installed and the credentials in place, the SDK client uses them when she runs the summarizer.